Lena, a freelance interior designer, has been keeping her tasks in the Productivity plugin for Claude for some weeks. With ten minutes before a site visit, she suspects that several entries have gone untouched too long and that Claude may be missing context on her newer clients. She wants a fast cleanup without a search through her whole inbox.

The command for this is:

```
/update
```

In the Productivity plugin, `/update` does two things. It performs a quick triage of stale items on the task list, and it checks for memory gaps, which are holes in the workplace memory that holds context about her work. The plain form is the quick option. Had Lena wanted a deep scan of email, calendar and chat, she would have used the longer form, `/update --comprehensive`.